**Q: We're adding a second workspace on Claude Platform on AWS, and our encryption key's policy names allowed workspaces. What order do I do things in?**

Create the workspace first, without selecting the key. A key policy that lists workspaces can't name one that doesn't exist yet, so choosing the customer-managed encryption key (CMEK) during workspace creation fails.

The sequence for a policy that lists workspaces is:

1. Create the new workspace with no key.
2. Add that workspace to the key policy, in each list of workspaces that the policy contains.
3. Attach the key to the workspace.

Watch the second step. The workspace must appear in every list, and a policy that leaves it out of one causes the attach to fail.